A developer documenting a podcast production agent is writing a table of every outbound call and the data terms attached to it. One step has a fast model assembling show notes while a more capable model suggests the structure. She needs to know which endpoint that row should name.

That step uses the advisor tool, a beta feature in which an executor model doing the task consults an advisor model for strategic guidance. Its data handling terms apply to this endpoint:

```text
/v1/messages with advisor tool
```

For `/v1/messages` requests that use the `advisor` tool, the terms have two parts. The tool is eligible for zero data retention, with restrictions on Covered Models such as Claude Opus 5.6, and it is not HIPAA eligible. She can also note in the row that advisor output is returned in the API response, with nothing stored server-side afterward.